A developer on Ubuntu or Debian who wants to run several Claude Code sessions side by side, review changes as visual diffs, work in a built-in editor and terminal, and see a live preview of an app can get all of that from the Claude desktop app. The same application also includes Chat and Cowork, its area for longer agentic tasks. On Linux, support for this app is currently in beta.